**Q: Doesn't the deal-sourcing skill just pull its targets out of my inbox and Slack history?**

No, it finds new targets through web search. In the discovery step, the deal-sourcing skill in Anthropic's anthropics/financial-services repository tells Claude to search the web for companies that match the user's private equity criteria. It points Claude to four kinds of material: industry reports, conference attendee lists, trade publications, and competitor landscapes. Gmail and Slack come in at the following step, the CRM check, where Claude looks for prior correspondence or internal discussion about the companies it has already found.